# Questions From the Author of a Simple MCP Server

These answers follow SEP-2549, a Final Model Context Protocol (MCP) proposal created on 2026-04-09. It records the accepted design, and the current MCP specification is the authority on present requirements.

**My tool list almost never changes. Why was keeping clients current so much work?**

Without a time-to-live (TTL) hint, clients learn of changes through push notifications, and both sides must build subscription and delivery infrastructure for them. That burden falls even on servers whose feature lists change infrequently or never. Reducing this complexity is one of the aims of SEP-2549.

**Which notifications does that machinery involve?**

Changes to `tools/list` are announced by `notifications/tools/list_changed`, and changes to `prompts/list` by `notifications/prompts/list_changed`. Both `resources/list` and `resources/templates/list` use `notifications/resources/list_changed`. For `resources/read`, the notification is `notifications/resources/updated`.

**What does my server add instead, and where is it defined?**

The results of those same five methods gain two fields. They belong to `CacheableResult`, a new standalone interface that extends `Result`. In the TypeScript schema it reads:

```typescript
export interface CacheableResult extends Result {
  ttlMs: number & { readonly minimum: 0 };
  cacheScope: "public" | "private";
}
```

`ttlMs` tells clients how many milliseconds the response may be considered fresh before they re-fetch, so they can cache the list and depend less on pushes. `cacheScope` determines who may cache the response.

**Do notifications go away?**

They stay. The TTL supplements the notification mechanism, the two can be used together, and the change is fully backward compatible.